Claude Opus 4.8 is the starting point for async tools on the Messages API: it and newer models support them. Async tools involve three things in a request. The wait tool is declared as `{ "type": "wait_20261101", "name": "wait" }`, a running result is a `tool_result` with `status: "running"`, and a late result is any result for a call after its first one. If a request to an older model contains any one of the three, the API returns a 400 error.